`Anthropic` and `AsyncAnthropic` are the two client classes that Anthropic's Python SDK offers for the Claude API. The first is synchronous and the second is asynchronous. Both come in the package named `anthropic`, so one install command and one import make them available.

```bash
pip install anthropic
```

```python
import anthropic

client = anthropic.Anthropic()
async_client = anthropic.AsyncAnthropic()
```